**Decision guide: matching a spreadsheet need to a Claude for Excel capability**

Claude for Excel is an add-in that puts Claude inside Excel for Pro, Max, Team, and Enterprise plans. Start from your situation and pick the capability that fits.

| Your situation | What to use |
|---|---|
| You have source figures but no model yet | Describe the model in natural language: "Build a three-statement model from this trial balance." |
| A template exists and needs filling | Ask the add-in to populate it: "Populate this LBO template with a $500M purchase price and 6x leverage." |
| A cell returns an error | Ask for the root cause: "Trace why cell H15 is returning #DIV/0." The add-in can also suggest a fix. |
| Data needs arranging or formatting | Request the native operation directly: sorting, filtering, pivot table edits, conditional formatting, or data validation dropdowns. |
| You need context from outside the workbook | Use a connector, such as S&P Global, LSEG, or Daloopa. |
| You repeat the same task often | Use a Skill. |

The last two rows are easy to confuse. A connector pulls external context into your workbook, while a Skill is a reusable task recipe that the add-in applies. Choose a connector when information is missing and a Skill when the procedure is what you want to reuse. Enabled Skills are applied automatically while you work.

Two kinds of need fall outside the add-in: data tables are unsupported, and so are macros and VBA operations. Use it only with trusted spreadsheets, because files from external sources, such as downloaded templates, can contain hidden instructions that manipulate the add-in.